**Q: Capacity planning question. For self-hosted Claude Managed Agents on Kubernetes, what ends the life of a session's storage?**

A: Two things do. Each session has its own volume at `/workspace`, the agent's working directory, and on Kubernetes that volume stays until the session ends or until the session passes an idle limit that you set. A sandbox stopping is not one of those triggers: the sandbox stops when the session is idle, and the next sandbox finds the same files. The 7-day removal of idle sessions' volumes belongs to the Docker Compose stack, so don't build it into a Kubernetes estimate. Base your plan on when your sessions end and on the idle limit you choose.